**Holding replies to send them in tidy rounds**

To smooth its load, a translation agency's backend collects glossary lookups and answers them every five minutes. Since Claude Sonnet 5.6 began requesting those lookups from scripts, jobs have been failing with container expiration problems.

The scripts come from programmatic tool calling, the Claude Platform feature in which Claude's code calls tools from a code execution container (tool version `code_execution_20260120` or later). That code waits about 4 minutes for a result and then stops, so a five-minute cycle can miss the window.

Two changes address this. First, the backend should respond to every programmatic tool call as soon as it can instead of holding results. Second, if the glossary search is itself slow, the agency should consider making it execute faster. The `expires_at` timestamp on the paused response should not set the pace, since it falls after the call times out.